Spend by project, located in Claude under Organization settings > Usage, shows spend by project tag (beta, Enterprise plans). The "Group by" menu selects the tag, the "Period" and "Product" menus narrow the results, and "Export CSV" downloads them. Data runs through the end of yesterday (UTC). On this page and in the CSV, private projects are listed as "Private project," although the Analytics dashboard, the Analytics API, and the Compliance API still show their real names.